**Q: Some webhook deliveries from Anthropic get through our firewall and others are dropped. We permit `160.79.104.0/21`. What could be missing?**

Check for the second source range. Each kind of outbound traffic that Anthropic lists can come from either of two ranges, and a rule for `160.79.104.0/21` covers just one. Webhooks can also come from `153.61.216.0/21`, as can connector and Git host traffic, among others. File downloads can also come from `153.61.208.0/21`.

Both smaller ranges sit inside `153.61.208.0/20`, so one more rule handles them:

```text
160.79.104.0/21
153.61.208.0/20
```

On Claude Platform on AWS and some other clouds and regions, some calls come from unlisted, changeable addresses, which these rules won't match. All Anthropic customers share the listed ranges, so keep additional access control in place.